**Newer usually means pricier, so I expect Claude Fable 5.2 to cost more in batches than Fable 5.1. Right?**

It's the reverse. Through the Message Batches API, Claude Fable 5.2 is billed at $4 / MTok for input and $20 / MTok for output, where MTok means a million tokens. Claude Fable 5.1 and Claude Fable 5 are both higher, at $5 / MTok in and $25 / MTok out.

The Mythos models follow the same split. Claude Mythos 5.2 matches Fable 5.2 at $4 input and $20 output per MTok, while Claude Mythos 5.1 and Claude Mythos 5 sit at $5 and $25. All three of those Mythos models have limited availability: only organizations verified through Anthropic's verification programs can use them.